A developer built a spend dashboard for a language-tutoring service that uses several Claude models. The formula prices all reused prompt content at one-tenth of the input rate, and its forecasts for Claude Opus 5.6 keep coming out too high.

The flaw is the single multiplier. In prompt caching, a cache read is input served from previously cached content, and its price as a share of base input price depends on the model:

- **2.5%:** Claude Fable 5.2, Claude Mythos 5.2, Claude Fable 5.1, Claude Mythos 5.1
- **5%:** Claude Opus 5.6, Claude Opus 5.5, Claude Sonnet 5.6, Claude Sonnet 5.5
- **10%:** other models

Claude Opus 5.6 has a $4 / MTok input price, so a read costs $0.20 / MTok, half of the $0.40 the dashboard assumed. The fix is a lookup keyed by model.